Fast mode is missing, billing is handled differently and limits are managed in another way, yet the documented Claude API rate limits, which cap how many requests an organization can make in a defined period, remain in force. A team moving a workload should account for those three differences when the destination is Claude Platform on AWS.